**Fixing an unanswered first message: where to make the change**

To get Claude answering again after a proxy has blocked message delivery in a Claude Code self-hosted environment (public beta for Team and Enterprise plans), reconfigure the proxy. It has to stop buffering or cutting off the streaming response that brings messages to the session. Verify the result by opening a new session and confirming a reply comes back. One tempting change accomplishes nothing except a longer delay until the session is stopped: increasing the runner's timeouts.